**Q: Why have a `cad_backend` field in the variant manifest when only one CAD tool is supported?**

It is there for future connectors. In the variant manifest contract of the claude-for-manufacturing plugin, Fusion is the one implementation behind the CAD adapter interface today. The contract still keeps `cad_backend` in the manifest header, so that a CAD connector appearing later drops in as a new enum value without a redesign. The field is optional and can be null, and its allowed values are `fusion` and `none`. A manifest of variants generated in Fusion by the `design-space-explore` skill carries:

```yaml
cad_backend: fusion
```